**Q: Our services are a mix of Java, Ruby and Go. After we unmark a customer, what does "EFS has ended" look like in each language?**

Retrieve the customer's user profile from the Claude API and read the Enterprise Frontier Safeguards (EFS) status field. It is `programs.efs`, spelled `Programs.Efs` in C# and Go. Once the eligibility mark is removed, the field usually becomes empty within seconds. The general empty value is `null`, and these languages show it differently:

- Java: `Optional.empty()`
- Ruby: `nil`
- Python and Rust: `None`

A value that persists after 10 minutes means some features might still be in effect, so contact your Anthropic account team. The field can also keep or regain a value if Anthropic approved the customer's own EFS application.